Kwame supports a city permitting office, and three new hires ended up with three different levels of Claude access without anyone choosing for them. He wants to predict where the next hire will land.

Claude for Government assigns a seat tier automatically when someone joins an organization, and it uses the first of these rules that applies:

1. The tier that one of the person's directory groups is mapped to.
2. The tier marked **New members start here** on the Tiers page.
3. The tier that has a **Limit** (an allocated number of seats), a free seat, and the lowest **Sort order**.

A hire in a mapped group therefore goes to that group's tier even when another tier is marked for new members. If the mapped or marked tier is full, the person gets no seat, even when another tier has one free.